A fund analyst distrusts reports that give forecasts with one paragraph of explanation. He wants to know how much reasoning will stand behind the numbers in a draft he has ordered.

Task 5 (Report Assembly) of Anthropic's initiating-coverage skill, in the anthropics/financial-services repository, gives Claude explicit amounts. Projection assumptions get 2,000-3,000 words with product-by-product detail. Scenarios get 1,500-2,000 words with specific Bull/Base/Bear parameters. The Company 101 sections, 6-8K words of company research from Task 1, are copied in verbatim. All 25-35 charts from Task 4 are inserted throughout the report. Every financial table from the Task 2 model and the Task 3 valuation is extracted, with none skipped. The skill gives its reason plainly: this is the final deliverable, and every section is to be written completely, without summarizing or abbreviating.